An experimental team at a sports-news site shares a Claude Console organization with the live match-summary feature. The head of engineering wants three things: a ceiling on the experimental team's workspace, a monthly figure for tokens and money spent, and a view of how productive the developers are with Claude Code.

One Console Admin API key, a stored secret that manages the organization it was created in, can call an API for each request. The Rate Limits API reads the organization's rate limits and sets workspace limits, which provides the ceiling. The Usage and Cost Analytics API reports token usage and cost for the monthly figure. The Claude Code Analytics API reports on Claude Code productivity. The key has no scopes to choose, so the program that holds it can also call the Admin API to manage members, invites, workspaces, and Developer API keys.